**Starting conversational skill creation with Claude**

Conversational skill creation begins in a new chat with Claude, where you state which skill you want. A skill is a playbook Claude references for a particular type of task. Suitable openers include "I want to create a skill for quarterly business reviews" and "I need a skill that knows how to analyze customer feedback." If you are unsure what else to include, ask Claude for guidance.